**Building message history so each tool call is answered right away**

When code assembles history for the Claude API, an assistant message that requests tools must be followed at once by the user message that answers them. A status update or any other message slipped in between violates the format. For async tools, the requirement covers the first answer to a call, and further results for the same call travel in later messages. Seeing "tool_use ids were found without tool_result blocks immediately after" is the signal to review whether your `tool_result` blocks are placed and formatted correctly.